**Is there an official forum or help desk for Claude developers?**

*Terse version: solo dev, odd question, nobody at work to ask.*

You have two channels. Anthropic's support team takes questions about Claude at support.claude.com, and there is a Discord community that you can reach through anthropic.com/discord. Either one is an option when you have a question. Some topics also have a dedicated page in the Claude Platform docs that may settle the matter: Choosing a model helps you set criteria and pick a model for your use case, Pricing lists complete rates, Model deprecations gives lifecycle status and retirement commitments, and the Quickstart shows how to make your first API call in minutes.